# Cookbook: one greeting to Claude Opus 4.6 on Bedrock from Go, Java or PHP

**Goal.** Send "Hello, world" to `us.anthropic.claude-opus-4-6-v1` on Amazon Bedrock's `bedrock-runtime` endpoint. The `us.` prefix selects US regional (CRIS) routing, so the request must reach a region that it covers, such as `us-west-2`.

**Before you start.** Use the last major SDK version before API version `2026-10-21`, and pin it. The latest version sends `2026-10-21` by default, which models numbered 4.6 or lower don't support on Bedrock and can reject with a 400 error.

**Go.** The option `bedrock.WithLoadDefaultConfig` makes the client use the default AWS credential provider chain. It comes from `github.com/anthropics/anthropic-sdk-go/bedrock`.

```go
client := anthropic.NewClient(
	bedrock.WithLoadDefaultConfig(context.Background()),
)

message, _ := client.Messages.New(context.Background(), anthropic.MessageNewParams{
	Model:     "us.anthropic.claude-opus-4-6-v1",
	MaxTokens: 256,
	Messages: []anthropic.MessageParam{
		anthropic.NewUserMessage(anthropic.NewTextBlock("Hello, world")),
	},
})
```

**Java.** Here the same credential chain arrives as a backend, `BedrockBackend.fromEnv()`, and a builder assembles the request.

```java
AnthropicClient client = AnthropicOkHttpClient.builder()
    .backend(BedrockBackend.fromEnv())
    .build();

var message = client.messages().create(
    MessageCreateParams.builder()
        .model("us.anthropic.claude-opus-4-6-v1")
        .maxTokens(256)
        .addUserMessage("Hello, world")
        .build()
);
```

**PHP.** Import the `Anthropic\Bedrock` namespace, call its `fromEnvironment()` factory, and pass named arguments.

```php
<?php

use Anthropic\Bedrock;

$client = Bedrock\Client::fromEnvironment();

$message = $client->messages->create(
    maxTokens: 256,
    messages: [
        ['role' => 'user', 'content' => 'Hello, world']
    ],
    model: 'us.anthropic.claude-opus-4-6-v1',
);
```

**Variation.** For global routing, write `global.anthropic.claude-opus-4-6-v1` as the model value. In all three languages the client construction stays as shown, because the prefix on the model ID is what chooses between global and US regional routing.